Gareth's Model Context Protocol (MCP) server lets sales reps look up customers from a chat. The trouble is that a search can return hundreds of accounts, and reps have to scroll a wall of text and retype a name. He tried elicitation, the MCP way of collecting structured input from a user, but its flat forms can't give him a list that reps can search.

MCP apps fit this case. They extend an MCP server with interactive UI widgets rendered inline in chat, including forms, searchable pickers, charts and live dashboards. In the `mcp-server-dev` plugin, the `build-mcp-app` skill adds these widgets, and the entry skill `build-mcp-server` hands off to it when elicitation's flat-form constraints don't fit. Gareth tells his coding agent that reps need a searchable picker, which points the build toward `build-mcp-app`.